**Troubleshooting a TypeScript browser toolset driver**

These entries cover drivers that extend `BetaAbstractBrowserToolset20260801` in the Anthropic TypeScript SDK (beta) to operate a browser for Claude's browser use tool.

**An input type can't be found in the toolsets path.** Inputs and results are split across two paths. `@anthropic-ai/sdk/resources/beta` exports `BetaBrowserNavigateInput`, `BetaBrowserScreenshotInput`, and `BetaBrowserLeftClickInput`. Look in `@anthropic-ai/sdk/helpers/beta/toolsets` for `ToolError`, `BetaBrowserNavigateResult`, `BetaBrowserToolsetOptions`, `BetaScreenshotResult`, `BetaToolsetCallContext`, and `BetaURLContext`.

**A screenshot result was ported from Python with `media_type`.** TypeScript spells the field `mediaType`. The result holds base64 data for the tab named by `input.tab_id`:

```typescript
protected override async screenshot(
  ctx: BetaToolsetCallContext,
  input: BetaBrowserScreenshotInput
): Promise<BetaScreenshotResult> {
  return { data: await this.backend.pngBase64(input.tab_id), mediaType: "image/png" };
}
```

Here `this.backend` is your automation wrapper.

**It is unclear what `navigate` should return.** Its input carries `url` and `tab_id`, and it resolves to a `BetaBrowserNavigateResult` of the form `{ url, status, title }`.

**The click handler returns a success string.** Drop it. `left_click` reads `target` and `tab_id` and is typed `Promise<void>`; Claude is given "Clicked." as the outcome.

**An allowlist built from the example URL policy refuses an address.** That example function, which vets `navigate` URLs and is not meant for production, admits `about:blank` and otherwise only `http` or `https` URLs. The host must match an allowed name exactly or end with a dot plus that name. Before parsing, it prepends `https://` to a URL with no scheme and swaps `\` for `/`, matching how browsers read web URLs. URLs that don't parse are refused.